# Migration log: splitting a shared `http.py` for `anthropic` Python SDK 1.x

**Starting point.** One file holds two things: a client for our inventory service, and `TracingTransport`, a wrapper that records the requests of the `anthropic` Python SDK and passes them to an inner transport. Both were written against `httpx`.

**Background.** SDK 1.x runs on `httpx2`. It is the maintained fork of `httpx` and is API-compatible, with matching classes and behaviour, so the tracing logic can stay as written. What has to change is the package that the SDK-bound classes come from.

**Import choice.** Aliasing with `import httpx2 as httpx` suits a module that uses `httpx` for the SDK alone. This file also talks to the inventory service, so it imports the two packages next to each other and converts only what goes to the SDK.

**First attempt, incomplete.** I changed the base class and left the constructor building `httpx.HTTPTransport()`. A wrapper in that state delegates to the old library and hands the SDK `httpx.Response` objects. The base class and the inner transport have to move together.

**Final version.**

```python
import httpx
import httpx2
from anthropic import Anthropic, DefaultHttpxClient

inventory = httpx.Client()  # not used by the SDK

class TracingTransport(httpx2.BaseTransport):
    def __init__(self):
        self._inner = httpx2.HTTPTransport()
    ...  # tracing and delegation logic unchanged

client = Anthropic(http_client=DefaultHttpxClient(transport=TracingTransport()))
```

**Dependency note.** `httpx` remains in the manifest because the inventory client needs it. That is the only justification, and the entry should go if no code outside the SDK uses `httpx` any more.